AI Fluency, as defined in the Claude Academy course AI Fluency for Students, means using AI effectively, efficiently, ethically, and safely. The definition has four parts, so it covers more than getting results from an AI system: ethical use and safe use belong to it alongside effectiveness and efficiency. The course introduces this definition in the video of its first lesson.